The text editor tool, offered through the Messages API on Claude Platform, gives Claude direct interaction with a developer's files. With it, Claude can view a file, create a new one or edit an existing one. Its scope is text files in general: source code qualifies, and so do other text documents. The tool fits work where the goal is hands-on help with debugging, fixing or improving a file, as opposed to a reply that only proposes changes.